**Why twenty sessions produced so few alerts**

Declan watches telemetry for a software agency. A developer opened many Code sessions on a laptop where Claude Code managed settings had replaced the Claude Desktop policy, but the collector showed one alert. The next morning a second one arrived.

That pattern matches how Claude Desktop sends `desktop_local_policy_check_failed`. It sends the event when it first finds a policy limit missing, once for Code sessions and once for sessions in the Claude tab. It sends the event again in these cases:

* Other limits are missing later.
* A limit is missing after a restart of Claude Desktop.
* A limit is missing after the check had passed.

The morning alert fits a restart with the problem unfixed. Declan shouldn't count events as affected sessions, and he shouldn't read a pause as a fix, since the collector doesn't show recovery.